# Annotated Template: Reported Results vs. Estimates

Step 3 of the earnings-analysis skill's workflow, "Extract Key Metrics," has Claude fill in the structured summary below. The skill ships with the earnings-reviewer plugin in Anthropic's financial-services repository.

```
REPORTED RESULTS vs. ESTIMATES:
─────────────────────────────────────────────────
                    Reported    Our Est    Consensus    Beat/(Miss)
Revenue             $X,XXX      $X,XXX     $X,XXX       $XX (X%)
Gross Margin        XX.X%       XX.X%      XX.X%        XXbps
EBITDA              $XXX        $XXX       $XXX         $XX (X%)
Operating Profit    $XXX        $XXX       $XXX         $XX (X%)
EPS (Adjusted)      $X.XX       $X.XX      $X.XX        $X.XX
EPS (GAAP)          $X.XX       $X.XX      $X.XX        $X.XX

KEY BUSINESS METRICS:
─────────────────────────────────────────────────
[Metric 1]          XXX         XXX        XXX          +X% YoY
[Metric 2]          XXX         XXX        XXX          +X% YoY
[Metric 3]          XXX         XXX        XXX          +X% YoY
```

**Reported column.** The checklist that precedes this step requires full financial results, such as revenue, earnings per share (EPS) and margins, from the actual release. It also requires that Claude has searched for "latest earnings," read the press release, opened the call transcript and verified its date, and confirmed that the quarter is the most recent.

**Consensus column.** These estimates come from Bloomberg, FactSet, Refinitiv or Yahoo Finance and must predate the earnings release. Claude is told to look for an "as of" date earlier than the announcement, and the checklist asks for that source date to be in hand.

**Beat/(Miss) column.** The unit changes by row. Revenue, EBITDA and operating profit carry a dollar amount and a percentage. Gross margin is given in basis points (bps). Adjusted EPS and GAAP EPS each show a per-share dollar amount with no percentage.

**Lower block.** Key business metrics end in a year-over-year (YoY) change.